A freelance journalist working on a story about shipping companies wants Claude to look things up as they stand today, open the articles it finds, and pull basic information about the firms involved. She would prefer one add-on that covers all three jobs.

Oxylabs Web API, a plugin listed in the Claude marketplace and made by Oxylabs, fits that need. It gives Claude three abilities through the Oxylabs Web API: live web search, page reading and company lookup. Search finds current results, page reading retrieves the content of a web page, and company lookup returns company profiles. To get it, the journalist opens the plugin's listing at claude.com/marketplace/plugins/oxylabs-web-api and selects "Add to Claude", which opens in a new tab.